The schools and districts plan of Claude for Teachers is a free Anthropic plan for US K-12 institutions. It extends Claude for Teachers to every educator on the school or district domain through centrally managed accounts, with enterprise-level features like role-based access controls and single sign-on (SSO). The plan includes K-12 terms and a student data privacy agreement, and it states that models are never trained on conversations.